A data retention exemption on a cloud account is a reason to contact your Anthropic account team before you link that account in the Verification Portal. The same holds for an account that already has zero data retention (ZDR). Offering ZDR to your end customers also calls for that conversation first, and it adds a task: plan how you'll separate eligible traffic before linking any account at all.